The sandbox in Claude Desktop on third-party (3P), the VM where the agent runs code, mounts an attached network folder on Windows alongside local folders when the drive was mapped and reachable at the time the sandbox started. In that state, the agent's file tools and its shell commands both work in the folder. One exception applies: shell commands never reach an attached folder that sits below a DFS link.